**`NODE_PATH` in a Claude Code plugin's MCP server `env`**

`NODE_PATH`, set in the `env` of a plugin's MCP server configuration, lets the server use Node.js packages installed in the plugin's data directory. The value is `${CLAUDE_PLUGIN_DATA}/node_modules`, which Claude Code resolves to `~/.claude/plugins/data/<id>/node_modules`. The folder has to exist first. With a `SessionStart` hook that runs `npm install` in the data directory, it exists after the first session.

```json
"env": { "NODE_PATH": "${CLAUDE_PLUGIN_DATA}/node_modules" }
```